Defense in depth for a GitHub Actions federation rule can include verifying the GitHub owner separately from the subject string. A Workload Identity Federation (WIF) rule controlling Claude API access matches on `sub`, and parsing that claim has edge cases. Stating the owner explicitly covers them, using a claim that GitHub's identity token carries on its own. Add it to the `claims` object as `repository_owner`:

```json
"claims": { "repository_owner": "your-org" }
```